**Q: I had just signed in to one Claude app, then signed in to Claude Desktop in the same browser and got sent to our identity provider, which asked me to pick an account. We're on Claude for Government. Is that normal?**

Yes. Claude for Government release 2026.09.22.1 changed sign-in for Claude Desktop so that signing in right after another app sign-in in the same browser goes through your identity provider. You may be asked there which account to use.

That release also updated the device sign-in approval page. The page began naming the application that asked to sign in, and it began warning you when the request came from a different network address than your browser. Check both before you approve a sign-in.